Which fields belong in a request to create an agent on Amazon Bedrock? For Claude Managed Agents (beta on that platform), the SDK's parameter types answer this, since the Amazon Bedrock resources come with their own types that show each request's fields. Agent creation uses `BedrockAgentCreateParams`. Java finds it at `com.anthropic.models.beta.bedrock.agents.BedrockAgentCreateParams` and C# at `Anthropic.Models.Beta.Bedrock.Agents.BedrockAgentCreateParams`, whereas Go names it `anthropic.BetaBedrockAgentNewParams`.